A Java developer at a hotel group has read the concierge agent's tool list twice and finds nothing unusual, yet each attempt to start a session returns a 400 error. A helper agent for the Antalya resort, it turns out, has a lookup named `ant__room_rates`.

That lookup is a custom tool, an operation that the hotel's code runs. Claude Managed Agents (beta, header `managed-agents-2026-04-01`) refuses a new session with a 400 error when a custom tool prefixed `ant__` appears in any of three places:

1. The session's own agent, after any overrides
2. An agent in the `predefined_agents` list of `subagents`
3. An agent in the `predefined_agents` list of `workflows`

Java and PHP spell the list `predefinedAgents`; C# and Go use `PredefinedAgents`. The fix is an update to the helper agent that sends `tools` with the lookup renamed or removed. Existing sessions are unaffected.